**Architecture decision record: Claude model for a legacy-codebase migration assistant**

**Status:** proposed.

**Context.** We are building an assistant on the Claude API that reads large parts of an old codebase, works out how modules depend on each other, and drafts replacements. The job combines long inputs, multi-step thinking and code generation. Current Claude models (Claude Fable 5.2, Claude Opus 5.6, Claude Sonnet 5.6, Claude Haiku 5.5) excel at long-context handling, reasoning and coding. Each has a context window of 1M tokens.

**Method.** Picking a model means establishing criteria first and then selecting the model that meets them. We follow Anthropic's Choosing a model guide at platform.claude.com/docs/en/about-claude/models/choosing-a-model. Our criteria are the quality of migrated code on our own evals, cost, and remaining model lifetime.

**Decision.** Start with Claude Opus 5.6 (`claude-opus-5-6`), described as a model for long-running agentic coding and knowledge work. Move to Claude Fable 5.2 only if evals on Claude Opus 5.6 at higher effort still fall short. Organizations that use zero data retention should check the data retention requirements before choosing either model.

**Cost.** Base rates for Claude Opus 5.6 are $4 per million input tokens and $20 per million output tokens. These figures are not the whole picture. The complete pricing, including batch discounts and prompt caching rates, is at platform.claude.com/docs/en/about-claude/pricing, and the budget must be built from it.

**Lifetime.** Claude Opus 5.6 retires not sooner than December 21, 2027. Anthropic lists the lifecycle status and retirement commitment of every model at platform.claude.com/docs/en/about-claude/model-deprecations, so we will compare our project schedule against that list before approving this record.